The `aws` option on the main `anthropic` package is how Python and Rust gain support for Claude Platform on AWS, Anthropic's own service on AWS infrastructure. Python requests it in square brackets and gets the `AnthropicAWS` class. Rust enables it as a feature and gets a client built with `anthropic::platforms::aws::Client::from_env()?`.

```bash
pip install -U "anthropic[aws]"     # Python
cargo add anthropic --features aws  # Rust
```